**Glossary: terms for custom tools in Claude Managed Agents self-hosted sandboxes**

These terms belong to a beta feature, offered on the Claude API and Claude Platform on AWS with the header `managed-agents-2026-04-01`.

**Custom tool.** A tool that the agent calls and your code executes. The executing code can be the worker in your self-hosted sandbox.

**`agent.custom_tool_use`.** The event by which the agent requests a custom tool call. After emitting it, the agent waits.

**`user.custom_tool_result`.** The matching event that carries the answer back to the agent.

**Sandbox reach.** The boundary of what a worker-served tool can touch. Since the tool runs inside the sandbox, it has the internal services, credentials and network egress configured there, and no others.

**`EnvironmentWorker`.** The SDK worker, present only in the Python, TypeScript and Go SDKs. It is the prebuilt worker that can serve custom tools.

**`tools` factory.** The `EnvironmentWorker` argument through which a custom tool's implementation is registered beside the built-in toolset. Go names it `ToolsFunc`. A Python example is `tools=lambda env: [*beta_agent_toolset_20260401(env), get_order_status]`, where `get_order_status` is an async function decorated with `@beta_async_tool`.

**`ant` CLI worker.** The other prebuilt worker. It provides no way to register a custom tool implementation.

**`requires_action`.** The stop reason of a session that has paused because a declared custom tool was called and neither a worker nor a client serves it. Workers answer only the tools registered with them, and the session remains paused until something posts the result.